Whether a website framed in an MCP App view loads for people in other organizations can't be inferred from a developer's own result in Claude. What the developer can check is their own organization's access to embedded sites, which for connectors added by URL is limited to certain organizations and not present in every conversation. The way to run that check is to test with a custom connector.